The Parameter Fixation Strategy skill in Anthropic's bio-research plugin lists "Flexibility = Resilience" among its key principles, because floating parameters, the project choices left open to change, provide pivot options. Another principle, "Not Forever," says parameters can be unfixed mid-project when a scientist is stuck. The skill's historical lesson is that the best technologies emerged from working within constraints, and it cites Illumina.